To supply Claude Cowork with standing context, a user has two features to study, according to the Claude Academy course "Introduction to Claude Cowork". One is global instructions and the other is projects. A learner looking for this topic should open the "Make Claude Cowork yours" part of the course and choose the lesson whose title names both: "Standing context: Global instructions and projects".